**Read-only access doesn't stop someone from exporting a Claude doc**

An owner who gives someone view-only access in Claude Docs should expect that the person can still take a copy out. Most shared docs are exportable regardless of access level, and outside invitees can export them too. What differs is a confirmation step. If the person is from outside the organization, or holds Viewer or Commenter access, they're asked to confirm every time they use the doc's "Export" option.